**Where Claude Code's error reports go, and how to stop them**

An administrator who wants the Claude Code CLI to stop sending operational error reports can set one of two environment variables, `DISABLE_ERROR_REPORTING` or `DISABLE_TELEMETRY`. These reports leave the machine only when the CLI talks to the Anthropic API directly and a rollout gate on the server side switches them on. Their destination is an optional entry on Claude Code's network allowlist, the Datadog host `browser-intake-us5-datadoghq.com`.